A Claude Tag Bundle credential applies to every path unless the request that adds it narrows the paths with the optional string list `path_prefixes`. The hosts that receive it must always be stated, as a list of strings in `allowed_hosts`. The request also has to carry a name in the `display_name` string, plus the secret and settings of one credential type in the `auth` object. These fields belong to the beta Claude Tag API for Claude Enterprise organizations.